Yuki's dashboard says few Claude Code sessions come from Slack, which contradicts what she sees in her team's channels every day. Her query filters on `client_platform="claude_in_slack"`.

The filter is too narrow. The Claude Code self-hosted runner, which executes cloud sessions on your own hosts in a self-hosted environment (public beta on Team and Enterprise plans), labels its Prometheus session counters with `client_platform`, the session's origin. Slack sessions carry one of two values, `claude_in_slack` with underscores or `claude-in-slack` with hyphens, depending on which Slack integration created them. An exact match on one spelling misses sessions that carry the other.

A regex selector catches both:

```
sum(claude_code_self_hosted_runner_sessions_started_total{client_platform=~"claude[-_]in[-_]slack"})
```

Yuki applies the same selector to the completed, failed and interrupted session counters, which are labeled the same way.